The reference architectures in Anthropic's financial services guide to building autonomous AI agents are blueprints for financial institutions deploying Claude-powered AI agents. The guide says that agents deployed this way are secure, scalable and seamlessly integrated with the institution's existing technology landscape. It applies that claim to both cases: an institution that starts with focused single-agent deployments, and one that scales to sophisticated multi-agent ecosystems.